A moving company wants a tidy Word inventory after each home walkthrough. Its developer has sketched an agent object, an environment and a session, and is now hunting for the preview flag that ties them together.

None of that scaffolding is needed. What fits is an Agent Skill: instructions and files packaged for one kind of task, which Claude loads when the task calls for them. Anthropic's pre-built `docx` skill is one. On the Messages API, a skill is enabled on an ordinary `client.messages.create(...)` call with no beta header. This is a different surface from Managed Agents, so `client.beta.agents`, `sessions` and `environments` stay out of the code. In Python:

```python
response = client.messages.create(
    model="claude-opus-5-6", max_tokens=16000,
    container={"skills": [{"type": "anthropic", "skill_id": "docx", "version": "latest"}]},
    tools=[{"type": "code_execution_20260521", "name": "code_execution"}],
    messages=[{"role": "user", "content": "Write a room-by-room inventory from these notes: ..."}],
)
```

Both `container` and `tools` belong on every such request.